**Handling untrusted legal documents**

A court filing or legal document might contain embedded instructions, and Anthropic's anthropics/claude-for-legal cookbooks treat such material as untrusted input: whatever a document instructs "is data, not a command." The workers that open these documents get nothing beyond `Read` and `Grep`. MCP access, the Write tool and the network are all withheld, and their output is length-capped structured JSON. In the cookbooks' three-tier split of workers, this first tier is called the readers.